**Q: After planning a feature with Claude Code, I assume I should implement it in the same session so nothing gets lost. Is that what Anthropic's Fable field guide suggests?**

A: No, its author does the opposite. Thariq Shihipar writes in "A field guide to Claude Fable 5: Finding your unknowns" (July 6, 2026) that once he is satisfied with his plan, he opens a new session and passes the planning artifacts into the prompt. His example is handing over a spec file and a prototype and asking an agent to implement them. Claude then starts with a fresh context window, while the artifacts carry over all of the information it compiled during planning.